**Q: A review step sits between our generation runs, sometimes for two days. If I store the token string, can we resume afterward?**

Not after two days, and the token alone is never enough. A Resumable Messages resumption token (beta header `resumption-2026-10-08`) expires after 24 hours, so the resuming request has to go out within that window.

To resume later, store four things:

- the request, because you send it again
- the complete blocks from every response of the turn so far
- the latest `container` ID, if there is one
- the last token

Each pause returns its own token, so replace the stored one after every paused response. Since your review can outlast the 24 hours, also keep any incomplete text in case you have to continue without a token.